**"Reminding a quiet agent to send progress updates"**

"Reminding a quiet agent to send progress updates" is a Claude Platform example pattern with two parts. The application counts the agent's silent tool-calling steps, meaning steps in which no update was written. It then sends a turn-scoped system message that asks Claude for an update. A progress update is a short note written between tool calls, available in beta on models including Claude Opus 5.5 and Claude Sonnet 5.6. The pattern is useful because these models write fewer updates in long chains of tool calls and at higher effort.